**Q: We maintain an MCP connector in the Claude directory. Apart from checking its status, what can we actually do with the listing?**

You can read reviewer feedback, edit the listing, and check the connector's metrics. Open the connector from the list of submissions in the developer portal at claude.ai/directory/manage.

When the status is **Changes requested** or **Not approved**, select **View feedback** to read Anthropic's notes, then address them and resubmit. Timing matters for edits. If you edit an **Approved** listing before publishing it, the listing returns to draft for another review. If the connector is already **Published**, the live listing stays until your edit is approved. A published connector also has health and usage metrics that you can check.